**Which license covers clinical-trial-forecast, and where do I read the terms?**

The license is Apache 2.0. Clinical-trial-forecast is a skill published in Anthropic's anthropics/life-sciences GitHub repository. It runs in Claude Science and estimates the probability that a registered clinical trial meets its goal, returning a cited report and the simulation model behind the number. The skill's README names Apache 2.0 in its License part and links to a file called `LICENSE.txt` for the terms, so that file is the place to read them in full.